# What counts as evidence: CI tools, the chat view and HTTP exchange files

For the computer-use-demo in Anthropic's claude-quickstarts repository, the `verify` skill (`computer-use-demo/.claude/skills/verify/SKILL.md`) ranks kinds of evidence that a change works. Its method is end-to-end: build the Docker image, run it, and drive the Streamlit UI headlessly through Playwright with a script called `drive.py`.

| Signal | What it contains | How the skill treats it |
|---|---|---|
| `pytest`, `ruff`, `pyright` | Results of the CI tools | "CI's job, not evidence" |
| `chat.txt` | The rendered conversation, `Tool Use: <name>` lines, any error box with traceback | Worth reading, but the rendering is not to be trusted for request details |
| `exchange-NN.txt` | One file per API round trip | The place to check `tools`, `anthropic-beta` and `tool_use` / `tool_result` blocks |
| `02-chat.png`, `04-http-logs-expanded.png` | Full-page screenshots | Listed among the outputs to read |

A `pytest` run can also mislead in one specific way. If the shell has `PYTEST_DISABLE_PLUGIN_AUTOLOAD` set, all async tests are skipped without any notice; passing `-p pytest_asyncio` or unsetting the variable restores them.

Beyond a plain run, the skill names three probes. Combining an older model with a newer tool version should end in a clean 400 shown in the error box rather than a crash. The other two are turning Thinking to Off before the first message is sent and switching from one model to another in the middle of a session.